**Where did this rule come from?**

A contractor named Hugo joined a project midway. Claude Code warns him at startup about a misspelled deny rule, and he has been opening configuration files one at a time to hunt for it.

The `/permissions` command answers this directly. Hugo runs it inside the Claude Code session and selects the rule:

```text
/permissions
```

The rule's details state its origin. Examples include:

- `From project local settings`
- `From CLI argument`, for a value passed with `--disallowedTools`
- `From enterprise managed settings`, for a rule in managed settings, which an organization deploys

The origin tells him what to do. He can fix a settings rule in its file and a `--disallowedTools` value in the command that launches Claude Code. A rule from enterprise managed settings is one he can't change himself, so he would forward the warning to whoever maintains those settings.